**Where vault secrets come from, and how they get purged**

Credentials stored in a Managed Agents vault never appear in a file-sync plan, because the sync neither reads nor compares them. They get in through an SDK or `ant beta:vaults:credentials create`, while a file such as `vaults/team.yaml` only creates the vault and changes its name. The sync can still destroy them: archiving a vault purges its secrets, and that archive happens when the vault is removed using the `--prune` flag of the Anthropic CLI's `ant apply`.